**`tool_options` in a Ruby `BaseTool`**

`tool_options` is where a Ruby `BaseTool` subclass, the Claude SDK's way of defining a tool for the beta Tool Runner, enables eager input streaming:

```ruby
tool_options eager_input_streaming: true
```

The tool's input then streams without server-side buffering or validation, and `BaseTool` lets a missing required field through, so `run` must validate. Apart from this form, the Go, Java, Ruby, C# and PHP SDKs carry the setting as a field on the tool param type, spelled `EagerInputStreaming`, `.eagerInputStreaming(true)`, `'eagerInputStreaming' => true` or `eager_input_streaming:`.